The developer of a construction-estimate assistant treats a multi-value limit update like a database transaction: either all of it lands or none does. One day the call errors, and only the first of these values is stored:

```json
{
  "limits": [
    { "type": "requests_per_minute", "value": 600 },
    { "type": "output_tokens_per_minute", "value": 100000 }
  ]
}
```

The Set Workspace Rate Limits endpoint of Claude Platform's Rate Limits API is all-or-nothing only during validation. After a request passes, entries are applied one at a time. If one fails, the request returns an error and the entries before it stay applied.

Sending the same request again is safe, because every entry sets or clears an absolute value. There is one catch: if a colleague changed either named limiter type in between, the resend replaces that change. The endpoint takes Admin API credentials and is unavailable on Claude Platform on AWS.